**Anthropic's vulnerability disclosure program and malicious MCP servers**

Anthropic's vulnerability disclosure program is the place to report a malicious MCP server. MCP, the Model Context Protocol, is the open standard behind Claude's custom connectors, which can link Claude to servers that Anthropic hasn't verified. When filing the report, the reporter should choose https://github.com/modelcontextprotocol as the Asset.